**Q: What does `{PARTIALS}` expand to in the `siege` DRAFT BRIEF?**

In the math-proof plugin's `siege` skill, `{PARTIALS}` is a placeholder in the instructions for drafting `proof.md`. It is empty in the SHORT tail (the tails are the post-round sequences) and whenever the final round R is below ESC_ROUND, the round where escalation starts. In the FULL tail with R ≥ ESC_ROUND, the newest [GOAL] ledger line is not certified, and the placeholder requires certain PROVED results written out in full with proofs. These are every result that settles a natural special case, gives an exact reformulation or reduction of the goal (stated as a theorem), or identifies the goal or its open core with a named known statement. They appear most general first, ahead of the statement of what remains open.